The on-call log at a property management platform shows only "400" and "403" when its onboarding job fails to register a customer's encryption key with Anthropic. The site reliability engineer reading it wants more than a status number.

Create External Key (beta, `POST /v1/organizations/external_keys` in the Claude API) has two error codes of its own. Each arrives in the response body as the value of `error.details.error_code`:

- `user_profile_not_found`, with HTTP status 400
- `sandbox_egress_restricted`, with HTTP status 403

She changes the job to log `error.details.error_code` next to the status. When the log shows `user_profile_not_found`, the field she looks at first is `user_profile_id`, which binds the key to the user profile representing that customer. The endpoint can also return the Claude API's general HTTP errors, so her handler keeps a fallback branch for failures that carry neither code.